A graduate student named Tobias has a dashboard of bird survey counts open in Claude. He wants to carry on with it in Perplexity and is looking for the right button to move it across.

The route goes through Claude's own menu when he uses the Perplexity Computer plugin, which is listed in the Claude marketplace. Tobias opens Share, then Export, then Send to, and sends the dashboard to Perplexity Computer. On the receiving side, Perplexity Computer rebuilds the dashboard in a new thread. That thread is where he can keep working on it in Perplexity. The full path to remember is Share > Export > Send to, and the result is a rebuilt dashboard in a fresh Perplexity thread.